# Six mistaken beliefs about the Plugins API

Each belief below sounds reasonable and is wrong for the Plugins API, the Claude Enterprise interface for managing an organization's plugins.

**"A second API key doubles my throughput."** Rate limits are counted across all of the organization's keys. They are separate from the organization's other Admin API limits, but extra keys add nothing.

**"Passing `organization_id` spends that organization's read allowance."** Such a read counts against the organization in which the key was created. A key with no organization of its own spends the parent organization's limit.

**"An empty page is the last page."** List plugins can return few rows or none while `next_page` is still set. Send that opaque cursor back unchanged as `page`, never parse or build one, and stop only when `next_page` is `null`.

**"A member's plugin is completely off limits."** Deleting it is allowed. Uploading to, changing the served version of, or setting the default for a member's plugin or personal marketplace returns `403`. A key that lacks the required scope also gets `403`, whereas a missing `x-api-key` header or an unrecognized key gets `401`.

**"A `404` means my ID is wrong."** It can, but the endpoints also answer `404` when the API is not enabled for the organization. An organization that is not a Claude Enterprise organization sees `400` with `this endpoint is not supported for this organization type`.

**"Staying under the rate limit makes parallel writes safe."** Simultaneous installation-setting writes (changes to who can use a plugin) for the same plugin can draw `503` with `x-should-retry: true`. Send them one at a time per plugin, and resend a refused write after a second or two.